Where an app is created determines whether it can use one beta feature. Take a company that reaches Claude through its Google Cloud project with Claude Models on Google Cloud (Anthropic managed), where Google Cloud handles access and billing. If it builds an app in that offering's organization, the feature is unavailable. An app created in an organization on the first-party Claude API is the way to get it. The feature in question is signing in with Claude (beta).